# The compaction block and its place in the message history

On-demand compaction, a beta feature of the Claude API enabled by the `compact-2026-09-04` header, turns a conversation into one `compaction` block that holds a readable summary and a `signature`. The API returns the block inside an assistant message. What happens to the history afterward is the application's responsibility.

The basic operation is a replacement. The messages that went into the compaction request are removed, and the returned assistant message stands in for them. The block is kept precisely as it arrived, `signature` included. Each later request contains one `compaction` block, never zero and never two, and each carries the beta header again.

Position matters because the API puts the summary where the block stands. The block must open the `messages` array, and two layouts satisfy this rule. It can be an `assistant` message by itself, or it can be the first content block of the first message, whichever of the roles `user` or `assistant` that message has. Should a summarized message remain ahead of the block, the request fails with a 400 error, `compaction_block_misplaced`.

A summary covers only what the compaction request contained. Turns taken after that request was sent fall outside it, so they are placed after the block without modification, and the API passes them to Claude unchanged. Compaction in the background is built on this property. It can produce two consecutive `assistant` messages, namely the block and then a reply that arrived during summarization. That sequence is valid because the block is still first.

Threshold compaction, the other kind, reverses the arrangement. There the block comes after the messages it summarizes, and the API drops those messages on the application's behalf.